**Q: Strategic Fit in the S&P Global Corp Dev tear sheet is basically lists of customers, vendors and rivals, right?**

No. In the Corporate Development (Corp Dev) tear sheet from S&P Global's tear-sheet skill, Strategic Fit Analysis is organized into three buckets: Customer Overlap, Technology / Product Complement, and Competitive Displacement. Each bucket has to be 2-3 sentences of analytical reasoning, not a list of company names. The skill's corp-dev.md reference file gives "Customers: Microsoft, JPMorgan, Google" as an example of a listing that is useless without context. Claude is told instead to explain what each overlap or complement means for an acquisition of the target.